**Q: Snowflake's SQL API says my NUMBER column has type "fixed". What other type names can show up?**

Each entry in `resultSetMetaData.rowType[]` describes one result column, and its `type` uses the API's own names. The snowflake-api skill's reference in Anthropic's claude-tag-plugins repository maps three of them to SQL types: `fixed` covers DECIMAL, NUMBER and INT, `real` covers FLOAT and DOUBLE, and `text` covers VARCHAR and STRING. The remaining values are `binary`, `boolean`, `date`, `time`, `timestamp_ltz`, `timestamp_ntz`, `timestamp_tz`, `variant`, `object`, `array`, `geography`, `geometry` and `vector`. An entry looks like this:

```json
{"name": "COL_A", "type": "fixed", "scale": 0, "precision": 38, "nullable": true, "length": null}
```